**Q: I'm about to host around 150 skill files that our bootstrap endpoint will point the Claude Office add-ins to. What does the file server need to do?**

In a third-party deployment of Claude for M365, each `url` in the bootstrap `skills` array has four requirements:

- It uses HTTPS.
- It doesn't redirect.
- It allows CORS for `https://pivot.claude.ai`.
- It downloads within 15 seconds, including any time spent waiting for a connection.

For a list as long as yours, serve the files over HTTP/2. The add-in downloads up to 20 files at a time, but over HTTP/1.1 a browser opens only about six connections to a host. The remaining downloads wait for a free connection, and that wait counts toward their 15 seconds.